Business teams that want to adapt systems to their own needs can do so without leaning heavily on engineers, Anthropic's case study says, by using the Claude-powered platform Lazy AI. Its CEO, Peter Szalontay, described the same benefit from his own experience as a product manager who had no time to relearn coding. He said he could now prototype software projects independently, "without bugging our engineers."